**Q: Where do I manage GitHub in Claude? Haven't connected it yet, if that matters.**

It doesn't matter. The GitHub integration is built into Claude and is managed from its own page, whether or not you've connected it:

https://claude.ai/customize/connectors/integration-github

This integration lets you add a repository to a conversation, or files and folders from a repository to a project, so Claude can read your code. To connect your GitHub account, open that page and select **Connect** or **Add**, whichever it shows for GitHub. The integration is available on every plan, including Free. On Team and Enterprise plans, though, you can connect your account only while GitHub is turned on for your organization.